A 200-character title fits a custom Agent Skill on Claude Platform, but only in one of its two name fields. The identifier in the `SKILL.md` frontmatter stops at 64 characters of lowercase letters, numbers and hyphens, with XML tags and the reserved words `anthropic` and `claude` excluded. That strict field is `name`. The roomier one holds up to 255 characters, can repeat a value used by another Skill in the workspace, and falls back to a value derived from `name` if you skip it. It is called `display_name`.